The same retry code passes on a laptop and fails in the test environment of a crossword-clue generator. The tests run inside a sandbox with limited networking, and only the case that resends a refused request with its credit token breaks.

The token belongs to fallback credit (beta header `fallback-credit-2026-07-01`; `claude-opus-5-5` is one supported model), which lets a refused request be retried on another model without paying to cache the conversation twice. The sandboxed call gets this 400 `invalid_request_error`:

```text
fallback_credit_token: cannot be redeemed from a sandbox with restricted network access; retry without it
```

The message points to where the retry was sent from: code in a sandbox with limited networking. The remedy is to send the retry with no token, so the developer adds a branch that drops it on this error.